A private equity associate needs a line describing where a logistics company stands against its competitors. His first attempt is too vague, and he wants a form that forces him to be specific.

The IB Terminology Reference gives three preferred templates for market position. It is found in the ib-check-deck skill of the pitch-agent plugin in Anthropic's anthropics/financial-services repository, and IB stands for investment banking. The templates are "#X player in [specific segment]", "Leading provider of [specific offering]" and "Differentiated positioning through [specific attribute]". Each has a bracket that calls for something specific: a segment, an offering or an attribute. The first also takes a rank in place of X. The associate picks the template that matches what he knows about the company and fills in the blanks.